**Troubleshooting the Claude Cookbook's ElevenLabs voice assistant (Python)**

**Symptom: "ERROR: ANTHROPIC_API_KEY not found" or "ERROR: ELEVENLABS_API_KEY not found".**

The notebook asserts that both keys exist before it builds any client, because Claude and ElevenLabs each require their own. Check that you copied `.env.example` to `.env`, that both `ANTHROPIC_API_KEY` and `ELEVENLABS_API_KEY` hold your actual keys there, and that `load_dotenv()` ran ahead of the `os.getenv` calls. Then confirm that each key goes to the matching client:

```python
load_dotenv()
ELEVENLABS_API_KEY = os.getenv("ELEVENLABS_API_KEY")
ANTHROPIC_API_KEY = os.getenv("ANTHROPIC_API_KEY")

anthropic_client = anthropic.Anthropic(api_key=ANTHROPIC_API_KEY)
elevenlabs_client = elevenlabs.ElevenLabs(
    api_key=ELEVENLABS_API_KEY, base_url="https://api.elevenlabs.io"
)
```

The Anthropic client generates replies, and the ElevenLabs client handles transcription and speech.

**Symptom: the spoken reply sounds disjointed between sentences.**

This is a known drawback of the notebook's sentence-by-sentence approach, which streams a `claude-haiku-5-5` reply and voices it in pieces. Text from `stream.text_stream` collects in a buffer, and a punctuation pattern marks where sentences end:

```python
sentence_pattern = re.compile(r"[.!?]+")
sentence_buffer = ""
# inside the messages.stream block:
for text in stream.text_stream:
    sentence_buffer += text
    if sentence_pattern.search(sentence_buffer):
        sentences = sentence_pattern.split(sentence_buffer)
```

Every complete sentence goes to ElevenLabs text-to-speech (TTS) as soon as it is detected. The TTS model does not know what comes next, so it treats each sentence as a standalone utterance, and the result sounds unnatural. The notebook's remedy is the ElevenLabs WebSocket API, which accepts streaming text input without sentence buffering, so chunks can go to the TTS engine as they arrive from Claude.